Four thousand highly variable genes is the number used when integrating across systems such as 10x and Smart-seq2 in Anthropic's bio-research plugin, where a code comment explains it as "More genes for cross-system". Selection uses the `seurat_v3` flavor on the raw `counts` layer, batched by system:

```python
sc.pp.highly_variable_genes(adata, n_top_genes=4000, flavor="seurat_v3", batch_key="system", layer="counts")
```

Verifying that both systems express the chosen genes, ahead of subsetting the data, is optional. This is the HVG selection step of the scvi-tools skill's sysVI workflow.